ES256 signs the ID tokens of every Sign in with Claude (beta) app that has not been switched in the Claude Console. It is one of two algorithms Anthropic uses for these signatures, and RS256 is the other. Anthropic signs each ID token from a sign-in, whichever algorithm is in effect, so that the receiving app can check that the token is real. ES256 remains in use until someone switches the app to RS256.